**Briefing: Design and Slides reach Claude Desktop on third-party providers**

*What was announced.* Anthropic's Claude changelog entry of November 19, 2026, "Design and Slides in beta on Claude Desktop with a third-party provider," introduced two kinds of output in beta. Organizations that run Claude Desktop through a third-party provider can now ask Claude to produce a design or a slide deck and then edit what it makes. The minimum release is Claude Desktop version 4.16336.0.

*Which setups qualify.* A third-party provider here means a provider that the organization configures for Claude Desktop to run through. The changelog gives Amazon Bedrock, Google Cloud and Microsoft Foundry as examples, along with a compatible gateway that the organization operates itself.

*What users get.* A user can request a design, a wireframe for instance, or a slide deck. The result appears as an artifact, and the user makes changes directly in that artifact.

*What has to happen first.* Running a qualifying version through a qualifying provider is not enough, because both Design and Slides are off by default. An admin enables them for the organization by turning on Artifacts and then turning on Design, Slides, or both. An organization that wants only decks can therefore enable Slides and leave Design off, and one that wants only designs can do the reverse.

*Status.* As of the November 19, 2026 announcement, the feature is labeled Beta. The changelog files it under the Desktop surface and the API account type.